**Q: Where do I set the geography for inference on Claude Managed Agents, and can a single session differ from the rest?**

The pin goes on the agent definition, through `model.inference_geo`. The notebook `CMA_pin_inference_geo.ipynb` in the anthropics/claude-cookbooks repository teaches data residency with this setting. It covers where the pin is enforced and how it interacts with the workspace-level `allowed_inference_geos` policy.

A single session can use a different geography: the notebook shows a one-session override with `agent_with_overrides`. A second notebook, `CMA_operate_in_production.ipynb`, also includes `inference_geo` pinning for residency among its production setup topics.